**How to answer your editor's import prompts in Claude API Java code**

You type a class name from the Claude API Java SDK and the editor asks you to confirm an import. These steps lead to the right one.

1. **Find the call first.** Check whether the class invokes `client.messages()` (non-beta) or `client.beta().messages()` (beta). The first draws on `com.anthropic.models.messages`, the second on `com.anthropic.models.beta.messages`.

2. **Slow down at `MessageCreateParams`.** Both packages define a class with this name, so accepting a suggestion without reading it can give you the wrong one. Choose `com.anthropic.models.messages.MessageCreateParams` for the non-beta call and `com.anthropic.models.beta.messages.MessageCreateParams` for the beta call.

3. **Check the response side against the same call.** `Message` and `StopReason` go with `client.messages()`. If the call is `client.beta().messages()`, the names you should be typing are `BetaMessage` and `BetaStopReason`.

4. **Confirm the non-beta building blocks.** `Model`, `TextBlockParam`, `ContentBlockParam`, `CacheControlEphemeral` and the `StructuredMessage*` classes all resolve to `com.anthropic.models.messages`.

5. **Expect two classes outside both message packages.** `AnthropicBeta`, the class with the beta-flag constants, is in `com.anthropic.models.beta` rather than the `messages` package beneath it. `StreamResponse` is in the `http` subpackage of `com.anthropic.core`.

A file built around `client.messages()` might end up with this header:

```java
import com.anthropic.core.http.StreamResponse;
import com.anthropic.models.messages.CacheControlEphemeral;
import com.anthropic.models.messages.Message;
import com.anthropic.models.messages.MessageCreateParams;
import com.anthropic.models.messages.Model;
import com.anthropic.models.messages.StopReason;
import com.anthropic.models.messages.TextBlockParam;
```